**Cache diagnostics: beta or GA?**

*I remember cache diagnostics arriving as a beta in May 2026. Did it ever graduate, and where does the field live?*

It did. The Anthropic CLI (`ant`) first supported the cache diagnostics beta in version 1.8.0 (2026-05-13). Version 1.36.0, released 2026-09-28, recorded cache diagnostics as generally available. The field is named `diagnostics`, and it appears on two types: Message and MessageCreateParams.

Version 1.36.0 also added a new thinking type, `between_tools`. If you want either the GA `diagnostics` field or the `between_tools` thinking type, 1.36.0 is the minimum CLI version to install.